**Outlook draft details in Claude for M365 metrics**

Claude for M365 metrics sent to Anthropic describe the shape of certain Outlook drafts. They do so when a user presses the button that opens or inserts an email draft Claude wrote and that draft isn't already saved in the mailbox. The metrics then give the size of the draft's HTML as one of five ranges, whether it has a table, whether it has a bulleted or numbered list, and whether the add-in changed how its lines are written to fit Outlook's size limit.